Two teachers share a hallway. One asks for "a lesson on magic-e"; the other asks for "r-controlled vowels." Each wants a lesson as wide as the request and no wider.

The `k12-lesson-plan-creation` skill in Claude for Teachers tells Claude to match a K–2 phonics lesson's scope to what was asked. A single-pattern introduction like the first request is a focused 30–40 minute lesson: a warm-up on the prerequisite sound, teaching the pattern, guided practice, independent practice and an exit ticket. It covers one pattern, a_e alone, with the others left as later lessons.

The second teacher named a whole category, so her lesson covers the category's distinct sounds: ar, or, and er/ir/ur. Those last three spellings are treated as one sound because they are one sound. The longer full literacy block is reserved for teachers who ask for their complete block.